Pinning an artifact makes it more visible but leaves access to it untouched. The Claude Compliance API distinguishes two kinds in its `GET /v1/compliance/activities` feed. A pin tied to an artifact type, like a design system that then shows in every member's picker, is logged as `claude_artifact_type_pin_updated`. A pin that puts the artifact first among the organization's shared artifacts is logged as `claude_artifact_organization_pin_updated`. Each type covers unpinning as well.